Someone checking which terms apply to switching off Anthropic's human review of safety findings on Anthropic-managed storage should look at the organization's agreement with Anthropic. Examples of that agreement are the Internal use only terms, the Commercial Terms of Service (anthropic.com/legal/commercial-terms) and the Service Specific Terms (anthropic.com/legal/service-specific-terms). The Claude Platform feature offered under those terms is Enterprise Data Controls, which is still in beta.